A solar-panel quoting tool stores no API keys at all. Its agent's sandbox code signs in to Claude with an access token, and a background worker has a secret of its own. The developer concludes that restrictions on sandbox calls are somebody else's problem.

That conclusion is wrong for Claude Managed Agents (beta, header `managed-agents-2026-04-01`). In a `limited` cloud sandbox, Claude API access tokens and other Claude credentials can fail on the same restricted calls, so the migration that moves those calls out has to include them. Two searches find them:

```bash
# Claude API access tokens
grep -rnE 'ANTHROPIC_AUTH_TOKEN|ANTHROPIC_PROFILE|fdrl_' .

# Self-hosted worker credentials
grep -rnE 'ANTHROPIC_ENVIRONMENT_KEY|ANTHROPIC_WORK_SECRET' .
```

The developer applies these terms to the files, repositories, agent prompts and deployments that sessions use, and then finds the sandbox code that calls the Claude API with each credential.